A greenhouse-monitoring startup wants growers to pay for their own Claude usage, and its sales lead would like to write that into contracts as a permanent, fixed integration. The developer is asked whether anything about it could shift.

It could. The fitting feature is Linked billing, which belongs to Claude Platform OAuth, and Claude Platform OAuth is a Beta Service: prerelease software. During the beta its endpoints, parameters and behavior can change, and it might not be suitable for production use. It is provided under the startup's agreement with Anthropic, such as the [Commercial Terms of Service](https://www.anthropic.com/legal/commercial-terms), together with the [Service Specific Terms](https://www.anthropic.com/legal/service-specific-terms). The developer can point the sales lead to both sets of terms and plan for the integration code to need updates.